**What is the Referent plugin in the Claude marketplace, and who is it for?**

Referent is a plugin listed in the Claude marketplace for law firms. Its listing describes it as a "Legal AI Native CRM for law firms." The plugin connects Claude to a firm's Referent workspace over MCP, the protocol through which its connector reaches mcp.referent.law. Once connected, Claude can work with the firm's records in Referent, from clients and matters to billing. Four skills come with it, for matter intake, matter briefs, time entry and billing preparation.